**New Go service, Claude from Model Garden. First steps?**

Install an SDK, then make your first request. That is the getting-started order for Claude Models on Google Cloud (Google managed), the offering in which Google operates Claude models as part of Google Cloud's Agent Platform and lists them in Model Garden.

The SDK is the Anthropic SDK for your language. For this offering the client name contains `Vertex`, written in lowercase in Go: `vertex.WithGoogleAuth()`. Your project needs the Agent Platform API (`aiplatform.googleapis.com`) enabled. You authenticate with Google Cloud credentials, such as Application Default Credentials, and Agent Platform IAM roles grant access. No Anthropic organization is involved.

Installation and the first call are covered at https://platform.claude.com/docs/en/build-with-claude/claude-models-on-google-cloud/google-managed.